**MCP Apps and context preservation**

MCP Apps, the interactive HTML interfaces that Model Context Protocol (MCP) servers return to a host application, live inside the conversation. That placement gives them an advantage over a standalone web app shared by link: they preserve context. The interface sits alongside the discussion that led to it. Users do not switch tabs to reach it, they do not lose their place, and they do not have to wonder which chat thread contained a particular dashboard.